Choosing between "you can handle this" and "loop in [X]" requires knowing who signs off above the user. Anthropic's regulatory-legal plugin learns this by asking where an issue goes when it needs someone more senior: a decision beyond the user's authority, a material regulatory change that rewrites practice, a comment letter taking a position for the company, or a policy gap needing a company decision. Acceptable replies are a person's name, a role such as GC, CCO or boss, or "I decide myself." The question is asked by the cold-start-interview skill in the claude-for-legal repository.